The founder of a biotech startup running its first trial asks who tells the federal regulator when something grave and unforeseen happens, and by when. Anthropic's clinical trial protocol skill places this duty on the sponsor. The sponsor reports to the FDA through IND Safety Reports for drugs (21 CFR 312.32) or IDE reports for devices (21 CFR 812.150). Fatal or life-threatening serious adverse events (SAEs) that are unexpected and related need an initial report within 7 calendar days and follow-up in 15 days. Other unexpected related SAEs are due within 15 calendar days. The IND/IDE annual report includes an SAE summary. A Suspected Unexpected Serious Adverse Reaction (SUSAR), meaning serious, unexpected and related, gets expedited sponsor reporting within the regulatory timeframes, and investigators at all sites are notified.